**Vision and search result blocks as inputs**

Vision lets Claude read and analyze images that you send. Search results are content blocks that carry results from your own search, each with a source and a title, so that Claude can cite them just as it cites web search results. Both are Claude Platform features for passing Claude material to work from.